**Q: Fun side project: I want a little tool that manages our team's custom emojis in Zoom Team Chat. Which scopes am I looking at?**

Three endpoints cover custom emoji, each with its own granular OAuth scope, as listed in the Zoom plugin's scope reference in Anthropic's knowledge-work-plugins repository. Adding a custom emoji uses `team_chat:write:custom_emoji`, deleting one uses `team_chat:delete:custom_emoji`, and listing them uses `team_chat:read:list_custom_emojis`.

All three also appear with an `:admin` suffix:

```
team_chat:write:custom_emoji:admin
team_chat:delete:custom_emoji:admin
team_chat:read:list_custom_emojis:admin
```

Copy the names carefully. The add and delete scopes end in the singular `custom_emoji`, while the listing scope has a `list_` prefix and the plural `custom_emojis`.